`organization_id` is the argument that every Zoho Books connector call takes, according to the Zoho Books reference of the month-end-prep skill in Anthropic's Small Business plugin. Claude is told to fetch it a single time and reuse the value for the remaining calls. The tool for fetching it is `list_organizations`. An alternative is `get_organization`, which supplies the id and additionally returns the organisation's locale fields.